**OTLP environment variables for exporting Claude SDK spans**

`OTEL_EXPORTER_OTLP_ENDPOINT`, `OTEL_EXPORTER_OTLP_HEADERS` and `OTEL_SERVICE_NAME` configure where Claude SDK spans go. The endpoint is a base URL, to which the exporter adds `/v1/traces`. Headers are comma-separated key=value pairs, needed if the backend requires auth. The service name is optional and overrides the Resource set in code. Set them before the process starts:

```bash
export OTEL_EXPORTER_OTLP_ENDPOINT="http://localhost:4318"
export OTEL_EXPORTER_OTLP_HEADERS="authorization=Bearer <token>"
export OTEL_SERVICE_NAME="ticket-service"
```

The SDK has no exporter options; it emits into your registered OpenTelemetry provider, where a Python `BatchSpanProcessor(OTLPSpanExporter())` ships the spans. SDK tracing is in beta.